During harvest season, an agricultural co-op lifted the spending cap on its recurring crop-report job. Harvest is over, and the developer fears that restoring the cap means rebuilding the job, having learned that single runs cannot gain a cap after they start.

The job is a deployment in Claude Managed Agents (beta, header `anthropic-beta: managed-agents-2026-04-01`), and deployments follow a looser rule. A session's `budget` is create-only and can never be added through an update. A deployment's `budget` can be added where none exists and re-added after being cleared. Its shape matches the one on CreateSession:

```json
"budget": {
  "type": "limit",
  "max_list_cost": { "amount": "1200", "currency": "USD" }
}
```

The amount is in cents, so `"1200"` is $12.00. This budget is copied onto each session the deployment fires, which gives every report its own hard cap on list-priced spend.